**Q: If `actual_subcontract_cost` is blank on a closed work order, the claude-for-manufacturing quoting skill should take that as $0 of outside work, shouldn't it?**

No. In the plugin's consolidated dataset contract, a null in any actual-cost column on the `production_work_orders` tab means that cost is not on file for that work order. The `quote-build` skill falls back to the next rung, its next basis for pricing that line, and says that it did so. A null is never read as zero cost.

A blank link is treated just as literally. When `production_work_orders.sales_order` is null, the commitment impact for that work order is "not traceable: the source holds no work order to sales order link". It is never guessed from the part and customer.